**Reply to a partner asking whether their agents can reach our MCP server**

Thanks for asking about access for agents that run in Claude Managed Agents. The mechanism we would use is the workload authorization grant. Anthropic signs a short-lived JSON Web Token (JWT) that names one of your agents and your organization, then presents it to our OAuth authorization server. We verify it and hand back an access token, so each agent calls our MCP server under its own identity.

Four points affect your planning.

First, the feature is in beta on the Claude API, under the Managed Agents beta header `managed-agents-2026-04-01`. Before we can test our server against real grants, we have to request access at https://claude.com/form/workload-authorization-grants.

Second, it isn't eligible for zero data retention (ZDR). The one exception is self-hosted Managed Agents under Legacy ZDR. Sessions are stateful, and their transcripts remain until they are deleted.

Third, you mentioned `claude-sonnet-5-6` and `claude-opus-4-8`. Both are supported, as are `claude-fable-5-2`, `claude-mythos-5-2`, `claude-mythos-preview`, `claude-opus-5-6`, `claude-haiku-5-5`, `claude-haiku-4-5-20251001`, `claude-sonnet-4-6` and `claude-opus-4-5-20251101`, among others.

Fourth, this work won't cover your Claude Tag deployment. Grants from Claude Managed Agents are based on the Workload Authorization Grant draft specification, while Claude Tag issues tokens in another format that fails those checks. Supporting Claude Tag is a separate project that follows the "Connect an authorization server" guide for Claude Tag federated access.

On our side, the MCP server has to implement MCP authorization, speak the streamable HTTP transport, and answer at a public `https` URL on the default port.